Dmitri, an analyst who distrusts vendor claims, wants to know whether working engineers favored a newer model's circuit designs when they could not tell which model made them. Anthropic reported such a test on December 12, 2025. It ran a blind head-to-head evaluation on a test set of generated reference designs, the schematics that show what components a chip needs to operate. Three models were used: Claude Opus 4.1, Claude Sonnet 4 and Claude Sonnet 4.5. The judges were electrical engineers at Diode Computers, Anthropic's partner on the initiative. Anthropic found that they preferred Claude Sonnet 4.5's reference designs 8 out of 10 times. In his notes, Dmitri records the figure as Anthropic's reported result and as a measure of the Diode engineers' preference.